**Q: New to this kit. I think `lessons.md` gets pre-filled from past incidents during oncall-kit setup instead of starting blank. True?**

True. During Phase 1 (Mine), the `oncall-setup` skill in Anthropic's oncall-kit repository has Claude seed `lessons.md` from `templates/lessons.md`. The file gets one entry per distinct resolved incident, ordered newest first. Entries use the formats that the template defines, which are incident, investigation and GOTCHA. Claude is also told to write the file's opening Status banner. The triage reference files drafted in the same phase include known-cause pointers into `lessons.md`.